Budgeting cache points for an agent prompt on Claude comes down to simple arithmetic: a request has 4 breakpoint slots in total. A developer who marks four content blocks with `cache_control` has used them all. One who also wants the growing conversation cached without moving markers must stop at three additional marked blocks, because that convenience consumes a slot of its own. It is automatic caching, requested with a top-level `cache_control` field in the Messages API, and combining it with 4 explicit breakpoints returns a 400 error.